**Connecting the chat window to the agent session in the Chat SDK quickstart**

Vercel's Chat SDK owns the browser chat in the `managed-agents/chat-sdk` quickstart of anthropics/claude-quickstarts, while one persistent Claude Managed Agents session per conversation owns the research. Something has to join those two halves. That code runs the turn loop, handles the token previews that stream a reply as it is produced, and performs the session ownership check. All three responsibilities sit in one bridge file, `src/managed-agents.ts`.